A plugin submission to Anthropic's directory has three prerequisites: a plan and role that can submit, a repository on github.com that holds the plugin, and a GitHub account connected on claude.ai. The directory reads plugins from repositories on github.com. The developer portal at claude.ai/directory/manage checks whether the connected GitHub account can push to the repository, so the developer should connect the account first.